# Decision Guide: Local or Remote MCP Server for Claude

A server built on the Model Context Protocol (MCP), Anthropic's open standard for connecting AI applications with tools and data sources, runs in one of two places. It runs on the user's own device, which is called local MCP, or on the internet, which is called remote MCP. The location determines which integrations the server suits, so settle it early.

**Choose a local MCP server when** the integration targets the desktop or a local tool. The server runs on the user's device.

**Choose a remote MCP server when** the integration targets a web service or a cloud application. The server is hosted on the internet.

| What Claude should work with | Better fit | Where the server runs |
| - | - | - |
| A desktop note-taking application | Local MCP | The user's device |
| A utility installed on the user's machine | Local MCP | The user's device |
| An online booking service | Remote MCP | The internet |
| A cloud project-management application | Remote MCP | The internet |

**After deciding, where do you start building?** Treat the MCP documentation at modelcontextprotocol.io/docs as the source of truth for building MCP servers. The open specification is published at modelcontextprotocol.io. Teams working in TypeScript can begin with the TypeScript SDK at github.com/modelcontextprotocol/typescript-sdk, and teams working in Python can begin with the Python SDK at github.com/modelcontextprotocol/python-sdk. Cloudflare hosting support with OAuth is another starting resource, relevant to a team that needs somewhere to host its server.